A postdoc named Tomás heard at a lab meeting that Claude can launch single cell analyses for him, but he has never installed any Claude software on his computer and does not know where to begin. The piece he is missing is the Claude Desktop App. The 10x Genomics integration is available as a desktop extension in that app, and it relies on Claude's ability to use local connectors through a desktop extension. Tomás therefore needs to download the Claude Desktop App first. Once it is running, he goes to Settings > Extensions, clicks "Browse extensions", picks "10x Genomics" and clicks "Install". He finishes by authenticating with his 10x Cloud Analysis account.